**Hosted or self-hosted, when the destination of model calls matters**

If you need a say in whether agents' model calls go to a cloud provider, your own model gateway or the Claude API, the hosted version of Claude Managed Agents won't give you that option. A server that you run yourself will, and your Anthropic account team handles requests for access. This optional self-hosted feature is called choice of inference provider.